**How to make a strict tool call with the Python SDK and know what is retained**

Add `"strict": True` to a tool when you want Claude's tool inputs to follow the JSON Schema in `input_schema`. The request goes to the Messages API (`/v1/messages`). This example uses `claude-opus-5-6`, but strict tool use is offered on all Claude models.

```python
client = Anthropic()
response = client.messages.create(
    model="claude-opus-5-6",
    max_tokens=1024,
    messages=[
        {
            "role": "user",
            "content": "Search for flights to Tokyo departing June 1, 2026",
        }
    ],
    tools=[
        {
            "name": "search_flights",
            "strict": True,
            "input_schema": {
                "type": "object",
                "properties": {
                    "destination": {"type": "string"},
                    "departure_date": {"type": "string", "format": "date"},
                },
                "required": ["destination", "departure_date"],
                "additionalProperties": False,
            },
        }
    ],
)
```

Here is what happens to each part of the call:

1. The `search_flights` schema is compiled into a grammar. The pipeline that does this is the one behind structured outputs, which returns validated JSON responses.
2. That schema goes into a temporary cache, where it can remain for as long as 24 hours after it was last used.
3. The Tokyo prompt and Claude's reply are not retained once the API response has been returned. This holds unless the model has its own data retention requirements, or retention is needed to comply with law or combat misuse.

Besides the Claude API, the feature is available on Microsoft Foundry, Claude Platform on AWS, Amazon Bedrock, Amazon Bedrock (bedrock-runtime), and both the Google managed and Anthropic managed forms of Claude Models on Google Cloud.